**`kubectl` commands that verify an MCP tunnel connection on Helm**

The commands `kubectl get pods` and `kubectl logs`, filtered by the label `app.kubernetes.io/component=gateway`, verify a Claude Enterprise MCP tunnel on Helm. The first lists the gateway pods. The second reads their `tunnel-client` container logs and keeps lines containing `relay authenticated` or `at capacity`. An install with another install name uses it in place of `mcp-tunnel`.

```bash
kubectl -n mcp-tunnel get pods -l app.kubernetes.io/component=gateway
kubectl -n mcp-tunnel logs -l app.kubernetes.io/component=gateway -c tunnel-client --prefix --tail=-1 |
  grep -E "relay authenticated|at capacity"
```